**`data_refreshed_at`**

`data_refreshed_at` is a timestamp in each Usage and Cost Analytics API response, beside `data` (`Data` in C# and Go). Java and PHP call it `dataRefreshedAt`; C# and Go call it `DataRefreshedAt`. When two responses, such as a beta project tag report and its total, have different timestamps, the data was refreshed between the requests. The timestamp doesn't show changes between pages, although results can change there, because every page of a report repeats the first page's timestamp.